Zod isn't needed to get a parsed object out of `client.messages.parse()` in Anthropic's TypeScript SDK. A plain JSON schema works for Claude's structured outputs once a helper wraps it for `output_config.format`, and the result is then read from `response.parsed_output`. That wrapper is `jsonSchemaOutputFormat()`:

```typescript
import { jsonSchemaOutputFormat } from "@anthropic-ai/sdk/helpers/json-schema";

const format = jsonSchemaOutputFormat({
  type: "object",
  properties: { plan_interest: { type: "string" } },
  required: ["plan_interest"],
  additionalProperties: false
} as const);
// pass as output_config: { format } to client.messages.parse()
```

It performs no validation of the response, unlike `zodOutputFormat()`.